**Can my app nudge Claude in the middle of a turn, or am I stuck with whatever the system prompt produced? Users watch a blank status bar while tools keep running.**

Your app can step in. Progress updates are the notes Claude writes between tool calls, displayed on the Messages API through the beta `thinking-display-updates-2026-08-18` with `thinking.display` set to `"updates"`. Asking for them in the system prompt comes first, but supported models such as Claude Sonnet 5.5 write fewer in long chains of calls, so a turn can still go quiet.

For that case, have your loop count the tool-calling steps that pass silently. When too many have gone by for your interface, send a turn-scoped system message asking Claude for an update.